Sign-in to the Claude apps gateway fails at Rafael's bank because the identity provider (IdP) refuses a permission it does not recognize in the request. He wants to trim what the gateway asks for.

The `scopes` field in the `oidc` block of `gateway.yaml` controls this. The default is `[openid, profile, email, offline_access]`. Setting the field is a full override, so the new list replaces the default entirely, and it must include `openid`. It suits IdPs that reject unknown scopes, and IdPs that need a custom scope before they emit groups or email.

```yaml
oidc:
  scopes: [openid, profile, email]
```

This particular list has a cost. Dropping `offline_access` disables refresh tokens, so developers must re-run the browser login every `session.ttl_hours`, the session lifetime set in the `session` block.